**Hooks in `managed_settings.settings`**

`managed_settings.settings` redacts hooks by the same rules as the rest of Claude Code's managed settings. Fixed-option and numeric fields, such as a hook's `type` and `timeout`, show their real values. Each command, URL, `matcher`, and `if` condition is exported as `"[REDACTED]"`. The attribute is part of the `claude_code.managed_settings_resolved` OpenTelemetry event, requires Claude Code v2.1.274 or later, and is present only with `OTEL_LOG_MANAGED_SETTINGS=1`.